Escalation and human-in-the-loop design is how Anthropic's financial services guide to building autonomous AI agents handles handoffs for complex customer issues. Amazon Connect monitors sentiment and complexity scores and triggers escalation workflows when needed. Claude prepares detailed summaries covering history, attempted resolutions and recommendations. Lambda functions, meanwhile, enable real-time expert guidance without interrupting the customer experience.